**Adding or removing an app on a Zoom meeting**

When an integration needs to add an app to a Zoom meeting, it sends `POST /meetings/{meetingId}/open_apps`; the operation ID for that call is `meetingAppAdd`. Deleting a meeting app reuses the same path with a different method, `DELETE /meetings/{meetingId}/open_apps`, under the operation ID `meetingAppDelete`. According to the Zoom plugin's Meetings reference in anthropics/knowledge-work-plugins, which mirrors the official Zoom API Hub OpenAPI document, these two calls make up the whole In-Meeting Apps tag of the Zoom Meetings API.